`Webhook-Signature`, `Webhook-Id` and `Webhook-Timestamp` are the headers that Anthropic's webhook deliveries carry on the wire, according to `skill.md`, the setup guide for the Linear × Claude Managed Agents webhook bridge in the `anthropics/claude-quickstarts` repository. These names follow the Standard Webhooks spec. The guide notes that the docs give a different name, `X-Webhook-Signature`. The SDK's `webhooks.unwrap()` handles the difference, so it only matters to someone who verifies signatures by hand.